On Monday, a flat-pack furniture maker's developer created a lead agent that hands assembly steps to a saved instruction-writing agent. He left out a version number, assuming that meant "always the newest." On Wednesday he rewrote the writer's prompt, and the lead kept delegating to Monday's writer.

Claude Managed Agents (beta) resolves a versionless reference once. An entry such as `{"type": "agent", "id": agent.id}` in a `predefined_agents` list is pinned to the referenced agent's latest version at the moment the listing agent is created, or at the moment an update sends the list. Later edits to the writer are not picked up.

The fix is to update the lead agent and send `subagents.predefined_agents` again, which pins the current latest version. An update that omits the list keeps the existing pins. The same holds under `workflows`. These lists need the `multiagent_20261001` type, which is unavailable on Amazon Bedrock.